**I assumed the Operations plugin only looked at risk. Is there anything in it that also weighs what a supplier costs?**

There is. Besides `/risk-assessment`, the Operations plugin for Claude includes a skill named `/vendor-review`, which evaluates a vendor as a whole. It covers three things: a cost analysis, a risk assessment and a recommendation. The two skills differ in subject. `/risk-assessment` deals with operational risks, scoring each by likelihood and impact and listing mitigations with owners, while `/vendor-review` takes one vendor and includes cost in the evaluation. Both come with the plugin, so if your admin manages plugins, you can use them once Operations is available to you.